**Our Jira is self-hosted on Atlassian Data Center. Can I point Claude Tag's Jira & Confluence connector at our hostname, or is there another route?**

Use a custom connector, which is Claude Tag's option for Atlassian setups that the **Jira & Confluence** entry doesn't cover. Data Center falls outside that entry because it authenticates with a personal access token sent as a Bearer header. When you add the custom connector, choose the **Bearer** credential type and enter your instance's hostname under **Allowed websites**. One condition matters for self-hosted systems: in an Anthropic-hosted environment, the instance has to be reachable from the public internet. The **Jira & Confluence** entry remains the route for Atlassian Cloud sites such as `your-domain.atlassian.net`, using an API token created without scopes.